A university's media technician already has a Deepgram account and wants punctuated English text from Zoom lectures as they happen. Her question is how to open the live link to that service.

The Deepgram example in the RTMS skill of the partner-built Zoom plugin for Claude builds a client with `createClient` from `@deepgram/sdk`, reading the key from the `DEEPGRAM_API_KEY` environment variable. Inside the RTMS webhook handler, it opens a live transcription connection:

```javascript
import { createClient } from "@deepgram/sdk";

const deepgram = createClient(process.env.DEEPGRAM_API_KEY);

const connection = deepgram.listen.live({
  model: "nova-2",
  language: "en",
  smart_format: true,
  punctuate: true,
});
```

The options select the `nova-2` model and English, and turn on `smart_format` and `punctuate`. In the example the Deepgram client is created once at the top of the file, while the connection is created for each RTMS start event, next to the `@zoom/rtms` client whose audio it will receive.